**Legacy error code `-32002` in MCP**

`-32002` is the resource-not-found error code that Model Context Protocol (MCP) versions earlier than 2026-07-28 used. Version 2026-07-28 requires servers to report a nonexistent resource with the JSON-RPC code `-32602` (Invalid Params). Clients SHOULD nevertheless keep accepting `-32002` with the same meaning, for backwards compatibility. In MCP, a resource is data that a server exposes to clients and identifies by a unique URI.